Defending against a patent suit, counsel for a software vendor finds an older technical paper that seems to show every part of the asserted claim. With each element mapped to the paper, his business partners ask whether the patent is now as good as dead.

The chart does not establish that. The `/claim-chart` skill in Anthropic's claude-for-legal `litigation-legal` plugin states that it does not meet the clear-and-convincing burden for patent invalidity, nor the preponderance standard at trial. It produces a prima facie draft, a first-look showing, for attorney review.

He can build that draft against the prior art with:

```
/claim-chart --patent --invalidity --claim 1
```

The skill's summary readout reminds him that every cell is a lead and that the chart is "a draft, not a contention / brief / order of proof."